**How to answer a paused tool call in Claude Managed Agents (Java SDK)**

In a Managed Agents session, a tool call stops and waits for the client in two cases: its permission is `always_ask`, or its permission is `auto` and no determination was reached. The client replies by sending the session a user tool confirmation event. The calls below use the `client.beta()` namespace of the Anthropic Java SDK.

1. Import the two classes from `com.anthropic.models.beta.sessions.events`: `BetaManagedAgentsAgentEvaluatedPermission` and `BetaManagedAgentsUserToolConfirmationEventParams`.
2. Spot the pause. Take the tool-use event from the stream and test whether its `evaluatedPermission()` equals `Optional.of(BetaManagedAgentsAgentEvaluatedPermission.ASK)`.
3. Decide. You supply this logic yourself, here as `approve(event)`. It can put the question to a person or apply a rule of your application. With nobody attending the run, it should return a denial.
4. Send the answer, with the tool-use event's `id()` as `toolUseId`.

```java
var ask = Optional.of(BetaManagedAgentsAgentEvaluatedPermission.ASK);

// inside the event loop
if (event.isAgentToolUse()) {
    var call = event.asAgentToolUse();
    if (call.evaluatedPermission().equals(ask)) {
        boolean allow = approve(event);
        client.beta().sessions().events().send(session.id(), EventSendParams.builder()
            .addEvent(BetaManagedAgentsUserToolConfirmationEventParams.builder()
                .toolUseId(call.id())
                .result(allow
                    ? BetaManagedAgentsUserToolConfirmationEventParams.Result.ALLOW
                    : BetaManagedAgentsUserToolConfirmationEventParams.Result.DENY)
                .build())
            .build());
    }
}
```

`Result.ALLOW` permits the call and `Result.DENY` refuses it. The confirmation travels through the same `events().send(...)` method and `EventSendParams` wrapper that carry a user message.